**`request_uri` limits**

`request_uri` comes back in the response to a pushed authorization request, the call in which your back end gives `auth.claude.com` the details of a customer approval for Linked billing (Claude Platform OAuth, beta). Two limits apply to it: it works once, and it expires after 10 minutes. It can't be saved for later clicks. Send a new pushed authorization request each time a customer clicks the link button, and redirect with the `request_uri` that request returns.